Buyers at a coffee roaster remember Claude building them a blend-cost calculator in claude.ai, yet the company's searchable index of "things Claude made" has no trace of it. The indexer walks every chat and records what each message lists as an artifact.

That walk has a gap. With the Compliance API, an artifact created in a chat can be a code artifact, whose ID starts with `cart_`, and code artifacts are absent from the `artifacts` arrays that Get chat messages returns. The indexer needs a second pass through List code artifacts, which does return them. One limit affects the index design: List code artifacts does not identify the chat that each one came from, so those records should have no required "source chat" field.

The Compliance API's chat endpoints serve Claude Enterprise organizations and take a Compliance Access Key with `read:compliance_user_data`.